With `files-api-2025-04-14`, the old beta header of the Claude Files API, on a request, the response returns a file's expiry value only when an expiry is set. The API is out of beta, so Java code should call `client.files()` with no beta header (Claude Java SDK 2.56.0 or later) and read `expiresAt()`, an `Optional` that is empty for a file with no expiry.

```java
FileMetadata temporary = client.files().upload(
    FileUploadParams.builder()
        .file(Paths.get("/path/to/doc.pdf"))
        .expiresInSeconds(86400L)
        .build());
System.out.println(temporary.expiresAt());
```